**`server/discover` and server extensions**

The `server/discover` response of a Model Context Protocol (MCP) server is where a client reads the server's `extensions`, which declare the extensions that server supports. Reading it belongs to the second step of adding extension support to an MCP client, alongside the client's own declaration in `io.modelcontextprotocol/clientCapabilities` within each request's `_meta`. An extension is used only when both sides have declared it.